Rafael's desktop client sometimes repeats its opening handshake with a running agent session. The second attempt used to fail with `Already initialized`, so he wrapped it in code that swallowed that specific error.

Version 0.3.161 of the Claude Agent SDK for TypeScript made that workaround unnecessary. It made the `initialize` control request idempotent, meaning that sending it again gives the same outcome: a second `initialize` returns the same success payload instead of the `Already initialized` error.

The release also added an optional `pending_permission_requests` field to `ControlResponse`, mirroring `ControlErrorResponse`. On 0.3.161 or later, Rafael can drop his error-swallowing branch and look for `pending_permission_requests` on the successful response. Because the field is optional, his code must handle responses in which it is absent.